The single-message rule for `tool_result` blocks keeps parallel tool use working on the Claude API. When one assistant turn contains several `tool_use` blocks (Claude's requests to call tools), every matching result goes into the one user message that follows. In the schematic below, the names stand for whole content blocks:

```json
[
  {"role": "assistant", "content": [tool_use_1, tool_use_2]},
  {"role": "user", "content": [tool_result_1, tool_result_2]}
]
```

Giving each result its own user message is the wrong format and reduces parallel calls.